A sales manager at a job shop is about to send a quote for a machined bracket. She wants to know how much the machine time could swing, and she worries the customer will see that uncertainty and push back on price.

The quote-build skill in Anthropic's Claude for Manufacturing plugin gives her the swing without exposing it. Its hours ladder, which ranks the sources of machine time from rung 1 (a current routing) to rung 4 (first principles), gives every operation a low, an expected and a high figure. It does this twice, once for setup hours and once for run minutes per piece. Each bound names what produced it, so she can see where a low or high figure came from.

The range is printed on the internal cost sheet only. The customer quote carries prices.